# Self-test: four questions on Claude Fable 5.2 effort, with answers

Effort is the Claude API setting with the levels `low`, `medium`, `high`, `xhigh` and `max`. Answer each question before reading on.

**1. A team lowers effort because Claude Fable 5.2's replies are too wordy. Will that shorten them?**

Probably not. Effort has little influence on the length of the assistant's responses. It governs how much the model thinks, how many tool calls it makes, how long a turn lasts and how many tokens are used. Length and tone are changed in the prompt, and the prompt and the effort level should be tuned together.

**2. An application passes its evals equally at `medium` and `high`. Which level should it run?**

It should run `medium`. Going from `medium` to `high` raised Claude Fable 5.2's scores on most of the coding and knowledge-work evaluations that Anthropic tracks, but the step costs more tokens and turns take noticeably longer. Where your own evals hold at the lower level, move down.

**3. Does telling the model to answer directly, without deliberating, switch off thinking?**

Not reliably. When Anthropic tested such an instruction, Claude Fable 5.2 kept thinking at `medium` effort and above.

**4. A client raises effort on turn 10 with per-message effort, the beta feature (header `mid-conversation-output-config-2026-07-01`) that changes levels within a conversation and keeps the prompt cache. Which level applies on turn 11?**

The raised level still applies, because a change holds until another change replaces it. To return to the earlier level, make a second change. On a platform without per-message effort, the client sets a new top-level `effort` value on the next request, and that can invalidate the cached messages.